# Review: a cleanup runbook for Claude Code background sessions

A teammate proposed these steps for deleting Claude Code background sessions that `claude rm` refuses to remove:

```bash
claude rm <id>
# if the kept line says "worktree has commits that are not pushed anywhere":
git worktree remove --force <path>
claude rm <id>
```

**Comment 1: the quoted text is version-specific.** Only versions before v2.1.268 printed `worktree has commits that are not pushed anywhere` on the `kept` line, and only when `claude rm` couldn't summarize the commits. When it could, those versions put the summary on the `kept` line itself. Current output has a separate detail line, which reads `The worktree has unpushed commits` if no summary is available.

**Comment 2: one `--force` isn't enough.** Git needs the flag twice for a locked worktree:

```bash
git worktree remove --force --force <path>
claude rm <id>
```

The path is the one the refusal printed.

**Comment 3: state the scope and the cost.** The Git removal is the workaround for versions before v2.1.260, whose refusal didn't name the branch or commits and had no discard route. The runbook should warn that it loses uncommitted changes, while the branch and the commits survive.

**Comment 4: add the push route.** The refusal exists because Claude Code can't confirm the worktree's commits are saved elsewhere. To keep them, push so that they land on a remote-tracking branch such as `origin/claude/fix-login`, and then run `claude rm <id>` again.